A JDK of version 25 or newer is the prerequisite for the Java quickstart that makes a first Claude API call. Readers looking for a class declaration in that program won't find one. It consists of four Anthropic Java SDK imports, one for the client and three from the messages package, and then a `static void main()` method that prints through `IO.println`. This classless file is saved as `QuickStart.java`.

```java
import com.anthropic.client.okhttp.AnthropicOkHttpClient;
import com.anthropic.models.messages.Message;
import com.anthropic.models.messages.MessageCreateParams;
import com.anthropic.models.messages.Model;

static void main() {
    // create the client, send the request, print with IO.println
}
```